A risk was accepted on an automatic control in claude.ai, the automatic check later passed, and the acceptance is no longer in effect. On some automatic controls, that is how an accepted risk ends. A related rule is broader: for an automatic control like `sso_enabled` or an information-only control like `allowed_invite_domains`, a change in the control's current value ends whatever a person had recorded. Both rules govern attestations in Security posture.